**Q: I'm new to the Regulatory Counsel plugin and keep mixing up the pieces. My understanding is that one part spots the gap, another says what has to change, and policy-redraft writes the markup. Have I got that right?**

You have. In the regulatory-legal plugin of Anthropic's anthropics/claude-for-legal repository, the work runs in that order. Gap-surfacer finds the gap. Policy-diff names what needs to change. The policy-redraft skill then takes the next step and produces a marked-up redraft of the affected policy section. The skill describes that redraft as "small, specific, flagged," and treats it as a first draft for the policy owner to review rather than a finished policy.